Gustavo sent two quick messages to a background Claude Code task, a sentence of instructions and a `!git log` command, and both came back with delivery errors. He can't tell whether retyping them would create duplicates.

He sent them from the peek panel of agent view, the research-preview session list opened with `claude agents`. When a reply from that panel can't be delivered, the error message says whether it was saved. Claude Code sends a saved reply as the session's next prompt the next time he restarts the session, so that one needs no retyping.

A reply prefixed with `!` (a Bash command) or `/` is never saved, which means his `!git log` has to be sent again. For the plain sentence, he reads the error message, and he resends the sentence only if it wasn't saved.